**I thought subagents and hooks were taught in the cookbook's observability notebook, but I can't find them. Where are they?**

Look one notebook earlier. In the Claude Cookbook's agent SDK tutorial series (as of September 12, 2025), those topics belong to Notebook 01, Chief of Staff. It teaches four groups of material:

- advanced features, namely memory, output styles and planning mode;
- coordination of multiple agents through subagents;
- governance by means of hooks and custom commands;
- enterprise-ready agent architectures.

The Observability Agent is Notebook 02, and its focus is connecting to external systems through Model Context Protocol (MCP) servers. The series uses the SDK that the notebooks call the Claude Code SDK, and the Chief of Staff implementation is in `chief_of_staff_agent/`.